The asset-comps skill, part of Anthropic's anthropics/life-sciences GitHub repository, opens with Phase 1, called Enumeration. This phase runs in either of two situations: the file `progress.json` does not exist, or it exists and the following condition holds.

```
current_phase == "enumeration"
```

Enumeration's objective is to find all potential competitors for the subject asset, meaning the drug being analyzed. The skill asks for an exhaustive list, on the principle that including too many competitors is better than missing a key one.